Setting up a shared HTTP client for a solar panel installer, a contractor wants the base address, credentials and version flag in one config file before writing any code that manages which sites Claude can reach. The Claude Tag API handles those rules, which it calls domain entries, and its first requirement is the plan: only Claude Enterprise organizations can use it.

The API is in beta, and its beta header value is `experimental-claude-tag-2026-10-21`. Domain entries belong to a Bundle, so the Bundle's ID is part of the address that every domain request starts with:

```text
https://api.anthropic.com/v1/organizations/claude_tag/bundles/{bundle_id}
```

The client appends `/domains` or `/domains/{domain_id}` to that prefix. Each request has to carry an Enterprise Admin API key together with the Claude Tag API headers, so the contractor's config file holds the prefix, the key and those headers.